**Can an onboarding script issue new Claude API keys?**

No. A new API key has to be created in the Claude Console, and there is no Admin API call that produces one. A script can invite users and create workspaces, but key creation remains a Console step. What can be automated is oversight of keys that already exist: a scheduled job with an admin credential can list them, rename them, deactivate them, or archive them. In the Anthropic Python SDK, version 1.1.0 or later, those operations sit under `client.beta.organization.api_keys`.